**MCP tool call timeout error with an unanswered elicitation**

The timeout error for MCP tool calls was changed in Claude Code 2.1.310 (October 23, 2026) for one case: the session is non-interactive, and the call times out while the MCP server's elicitation (its request for an answer) is still unanswered. In that case the error began telling Claude two things, that no answer came and that it should not repeat the call.